Rafael administers the analytics team's workstations and gets a ticket: prepare a machine so an analyst can try an example in which several Claude agents work against a timer.

The example is the Claude Cookbook recipe "Multi-agent teams under latency pressure and budgets". It needs Python 3.11 or newer, the `anthropic` and `python-dotenv` packages, a Claude API key in `ANTHROPIC_API_KEY` (or a `.env` file), and some API credit. The notebook installs the packages and creates the async client of the Python SDK:

```python
%pip install -qU anthropic python-dotenv

import anthropic
from dotenv import load_dotenv

load_dotenv()
client = anthropic.AsyncAnthropic()  # reads ANTHROPIC_API_KEY from the environment
```

The analyst should be comfortable reading async/await Python (tasks, events, timeouts) and know the Messages API tool-use loop: a model turn, its tool calls, and the tool results sent back. Rate-limit headroom matters too, since up to five agents call the API at once.